The `start` skill in Anthropic's bio-research plugin names most tools with placeholders that begin with `~~` instead of product names. Examples include `~~literature database` for biomedical literature search and `~~chemical database` for a bioactive compound database. A note at the top of the skill sends users to CONNECTORS.md if a placeholder is unfamiliar or if they need to check which tools are connected.